# How to spend your first week with Claude Code

This plan is for a developer who has just installed Claude Code, Anthropic's agentic coding tool.

**1. Take the introductory courses.** Claude Academy, at academy.claude.com, offers free courses that you complete at your own pace. Two of them are "Claude Code 101" and "Claude Code in Action".

**2. Write a `CLAUDE.md` file.** Add this markdown file to your project root and list your coding standards and preferred libraries in it. Claude Code reads it at the start of every session.

**3. Open the same repository on a second surface.** A surface is a place where Claude Code runs: the Terminal, VS Code, JetBrains, the Desktop app, or the Web. All five connect to one underlying engine, so the repository's CLAUDE.md files, its settings, and its MCP (Model Context Protocol) servers work on each of them.

**4. Carry a task over to your phone.** When you want to begin a task locally and continue on mobile, run the following command and then open the Claude mobile app:

```bash
claude --cloud
```

**5. Read about larger jobs.** The blog post "A harness for every task" explains how the Claude Code team uses dynamic workflows, the Claude Code feature for orchestrating many subagents at once.